What's the right way to sign out after managing a Claude Console organization from the terminal? A developer on an auction-lot description writer wants his `org:admin` credential gone, on the server as well as on his laptop. The `ant` CLI has two logout forms, and each revokes tokens on the server:

```bash
ant auth logout --profile admin   # deletes that profile's credential
ant auth logout --all             # removes every profile and credential
```

His machine also has a `default` profile. He switches back with `ant profile activate default` and, since he won't need the admin credential for his next session, runs the `--profile` form with the name he signed in under.

A teammate whose only profile is the admin one has nothing to reactivate. She runs `--all`, so that the profile she signed in under doesn't remain the active one.